Having decided against saving a permanent key in GitHub, Oleksandr, a build engineer, now has several IDs from the Claude Console in a notes file and wonders which ones his workflow needs.

He is configuring workload identity federation for the Claude Code GitHub Action, in which the action trades the workflow's GitHub OpenID Connect (OIDC) token for Claude API access through a Console service account. Four inputs apply:

- `anthropic_federation_rule_id`: the federation rule ID, shaped `fdrl_...`
- `anthropic_organization_id`: his Anthropic organization ID
- `anthropic_service_account_id`: shaped `svac_...`, and optional because the federation rule created in the Console already targets a service account
- `anthropic_workspace_id`: shaped `wrkspc_...`, and optional when the rule targets a single workspace

Oleksandr's rule points at one workspace, so he sets just the first two inputs. His workflow also needs the `id-token: write` permission.